An observability engineer, Rafael, sees that Claude Code on his team's Linux machines works through the company proxy, yet its gRPC telemetry doesn't travel that way. He has set only `HTTPS_PROXY` and `NO_PROXY`.

On macOS and Linux, the gRPC exporter ignores the uppercase variables. To send Claude Code's gRPC telemetry through a proxy that accepts `http://` connections, Rafael must also set two lowercase ones:

- `https_proxy`: the proxy's `http://` URL. Claude Code's other requests then use this address too.
- `no_proxy`: all the hosts from his `NO_PROXY` list, comma-separated, without spaces, ports, or `*`.

```bash
export https_proxy=http://proxy.example.com:8080
export no_proxy="localhost,192.168.1.1,example.com"
```

He exports both before launching Claude Code, since it reads shell variables only once, at startup.